A developer trimming spend on a well-tuned Claude app, already on a current-generation model, would naturally lower effort step by step and never consider a larger model, assuming a higher tier must cost more. That assumption is unsafe, because measured per-run costs of adjacent tiers overlap and the higher tier can come out cheaper. The downward effort sweep is therefore never run by itself. It always carries a single extra cell (one model and effort pairing), the next-tier-up-at-low probe, which tests for a tier cost inversion.